Fixing a single typo in a config file still waits on a consult if it is the task's first change. The executor model can `grep` for the line and `cat` the file, and `ls` and `find` are equally allowed. It then calls the advisor model, and only afterward issues `edit_file`, `write_file`, or a bash command that changes state. The consult may sit in that same turn or a prior one, and task difficulty plays no part. This is the Hard rule in Anthropic's Haiku coding and Opus checkpoint prompts for the Claude API's beta advisor tool.